**Q: The Zoom Probe SDK report doesn't have the fields the docs describe. That means my network config is wrong, doesn't it?**

That pairs the symptom with the wrong cause. In the fast decision tree of the Probe SDK preflight runbook, from the partner-built Zoom plugin in Anthropic's knowledge-work-plugins repository, a report schema mismatch points to version drift between the docs and the installed package. The runbook separately advises re-checking report field names on upgrades.

A config mismatch belongs to a different branch. When the network diagnostic is incomplete, the tree points to a timeout, domain or config mismatch. For reference, the runbook's quick probe expects the network diagnostic to emit stats and a final report.